To retrieve reports on usage and cost programmatically, first check which type of Claude organization you have. A Claude Console (Claude Platform) organization gets them from the Usage and Cost Analytics API. For a Claude Enterprise (claude.ai) organization that API works too, and the reports can additionally be obtained through the Claude Enterprise Analytics API.